**Q: I run security at a mid-sized company and my instinct has been to block AI tools until things settle down. Does Anthropic take a position on that?**

Anthropic argues for the opposite. The description of its on-demand webinar "Enterprise Readiness: A CISO's Guide to Deploying Claude" opens with the line "The best security teams don't block AI." In Anthropic's view those teams lead the rollout, and they do it with full visibility into three things: who uses AI, what data it touches, and what agents can do.

That is Anthropic's own claim about good security practice. In the webinar, Anthropic's Dor Fledel and Belinda Neal walk through what a successful enterprise rollout of Claude looks like.